**Q: I've heard /draft-response in Anthropic's customer-support plugin has a standard four-part layout for replies. Correct?**

Correct, for most customer communications. The structure the skill prescribes is:

1. **Acknowledgment / Context (1-2 sentences)**: acknowledge what the customer said, asked or is experiencing, and show that you understand their situation.
2. **Core Message (1-3 paragraphs)**: deliver the main information, answer or update, specifically and concretely.
3. **Next Steps (1-3 bullets)**: state what you, the sender, will do and by when, what the customer needs to do if anything, and when they will hear from you next.
4. **Closing (1 sentence)**: sign off in a warm but professional way that reinforces you're available if needed.